# Decision guide: using Claude Code while away from your terminal

Three Claude Code features help when you step away, and each solves a different problem.

## The work must continue after the laptop closes

Use a **cloud session**. It runs on cloud infrastructure rather than on your machine, so closing the lid doesn't stop it. By default Anthropic manages that infrastructure, and the alternative is a self-hosted environment that your organization operates. There are five places to start one:

- claude.ai/code
- the Claude mobile app
- the Desktop app with **Cloud** selected
- `claude --cloud`
- a cloud scheduled task

## The session is on your machine and you want it from another device

Use **Remote Control**. A session in your terminal, in your IDE, or in the Desktop app with **Local** selected is a local session, not a cloud session. Remote Control is how you reach a local session from a different device.

## Claude should react to something that happens while you're gone

Use a **channel**. A channel is an MCP server that pushes events into a session that is already running, so Claude can respond to them while you're away from the terminal. Channels can work in both directions: Claude reads an inbound event and sends its reply back through the same channel. The research preview includes Telegram, Discord, and iMessage.

## Summary

| Need | Feature |
|---|---|
| Run somewhere other than your machine | Cloud session |
| Reach a local session from another device | Remote Control |
| Deliver outside events to a running session | Channel (research preview) |